**A test case worth adding: the direct call to a code-only tool**

When testing a Claude API client that uses programmatic tool calling (scripts in code execution, `code_execution_20260120` or later, calling your tools), feed each tool handler a `tool_use` block with `"caller": {"type": "direct"}`. Include the tools intended only for scripts, since a direct call to them can still happen. The field that marks them affects presentation to Claude and is checked against `tool_choice`, without enforcing anything stricter. Security decisions therefore cannot rest on that field, which is `allowed_callers`.